A head of partnerships at a software company already uses Crossbeam and has just started working with Claude. She wonders whether someone has already packaged partner-focused workflows for Claude, so that her team does not have to write its own instructions from scratch.

The Claude marketplace has a listing for this: a plugin called Crossbeam Skills, found at claude.com/marketplace/plugins/crossbeam-skills. The listing describes it as "Ready-made Claude Skills for partnership and go-to-market teams." Her partnerships group fits the first audience named there, and her colleagues on the go-to-market side fit the second. The skills come ready-made, which answers her worry about building them herself. To get the plugin, she opens the listing page and uses its "Add to Claude" link, which opens in a new tab.